A recipe-planning agent on Claude Mythos 5.1 corrects a single typo in the user's second message before resending a thirty-turn history. The developer expects a tiny effect, yet the trouble shows up on that request and on every later one.

Preserved thinking explains the spread. On models that have it, including Claude Mythos 5.1, a `thinking` block's `signature` covers every message before the block, and the Claude API requires the resent conversation to match. One edit to an earlier turn therefore invalidates every thinking block after it, so the fix in turn two reaches all the reasoning that followed. The same stale block also fails again on each later request that replays it.

The agent should leave the second message as originally sent and keep its history append-only. When counting damage, the developer should treat these repeated failures as one broken conversation.